Lucía taught herself Claude Code on weekend projects and never took Anthropic's introductory class. Now a staff data scientist, she worries that the next workshop will assume knowledge she lacks, and she wants a checklist before signing up.

Anthropic's Claude Code, Level 2 workshop expects participants to be comfortable with what Level 1 covers. The list has six items: CLAUDE.md, plan mode, skills, subagents, hooks and /code-review. That comfort can come either from attending Level 1 or from one's own use, so skipping the class does not rule Lucía out. She goes through the six one at a time. Anything she has not yet tried, she can practice on her own before the 90-minute session, which moves on to handing Claude Code whole projects.